**Quick one: should the Bundle from our Claude Tag on-call setup go in the nightly job that rotates secrets via the API?**

Leave it out. Some Claude Tag Bundles change only in claude.ai, and the Bundle that an on-call setup attaches is one of them. The Claude Tag API (beta, Claude Enterprise organizations only) can't change it, so make those changes in claude.ai.

The on-call Bundle is one example of a Bundle that the API can't change, so don't assume that every other Bundle is open to your job. When a person replaces a secret in claude.ai, the credential gets a new ID and the old one returns `404`, which matters if your job stores credential IDs. Individual read-only credentials are a separate limit: the API can't update or delete those.